Promotion, equity refresh, adjustment or no change: a manager picks one of these and justifies it when filling in the Compensation Recommendation at the end of a review. Just before that, the manager maps the employee's growth in a Development Plan, recording for each skill where the person is now, the level to reach and how to get there. Both items belong to the manager review template of the `performance-review` skill in Anthropic's human-resources plugin, where the compensation entry reads:

```markdown
### Compensation Recommendation
[Promotion / Equity refresh / Adjustment / No change — with justification]
```